# Side by Side: `user.tool_confirmation` and `user.custom_tool_result`

A custom tool is one that your client executes. In Claude Managed Agents (beta, `managed-agents-2026-04-01`), an agent, including one in a workflow run's thread, requests it with an `agent.custom_tool_use` event. Two reply events exist, and they name the call differently.

| | `user.tool_confirmation` | `user.custom_tool_result` |
| --- | --- | --- |
| ID field | `tool_use_id` | `custom_tool_use_id` |
| Payload | `result`: `"allow"` or `"deny"` | `content` blocks |
| Sent when | `evaluated_permission` is `ask` | You ran an allowed call |

Both ID fields take the `id` of the `agent.custom_tool_use` event. In Python, where `output` is the text that your tool returned:

```python
confirmation = {
    "type": "user.tool_confirmation",
    "tool_use_id": event.id,
    "result": "allow",
}
tool_result = {
    "type": "user.custom_tool_result",
    "custom_tool_use_id": event.id,
    "content": [{"type": "text", "text": output}],
}
```

The value of `evaluated_permission` picks the sequence. With `allow`, run the tool and send the result. With `ask`, send the confirmation before anything else, then run the tool and send the result only if you approved. With any other value, don't run the tool.

Timing affects both replies. A client that works through calls one by one makes every other call wait while a person considers an `ask`. The call under review can close in that window, after an interrupt or when the server archives its thread, and such a client runs the tool regardless. The server can then refuse the late result, so catch `anthropic.BadRequestError` around the send.